**Can we opt in to Anthropic's reviewers while on EFS?**

*Our team is small, and we'd happily let Anthropic look at whatever monitoring flags.*

No. In a workspace on Enterprise Frontier Safeguards (EFS), currently in beta, Anthropic Human Review is always off. EFS includes review of Safety Cases by people at your own organization, so your team handles findings.

Review by Anthropic staff is tied to a different setup, with two conditions: the workspace is on Anthropic-managed storage, and Anthropic Human Review is turned on. A small, specialized team at Anthropic can then review what automated safety monitoring finds. Such a workspace isn't on EFS, because Anthropic stores encrypted copies of its prompts and responses.